**Q: I've handled plenty of DSARs by hand. How much legal research does the privacy-legal dsar-response skill expect before it drafts anything?**

Research comes before proceeding, and it is done right by right. For each right invoked in a Data Subject Access Request (DSAR), the skill in anthropics/claude-for-legal tells Claude to identify whose law applies: GDPR, UK GDPR, CCPA/CPRA, other US state privacy laws or sectoral regimes. Claude is then to cite the controlling statute or regulation with pinpoint references, covering the specific article or section, the scope of the right and any carve-outs.

Effective dates are to be noted as well, since the skill says data subject rights are amended frequently, with new state laws each legislative session. Where a rule is unconfirmed, Claude is told to flag the uncertainty and escalate for attorney verification rather than state it.